**Permitted fallback models: the two cases they govern**

Permitted fallback models are defined per requested model on Claude Platform, and they constrain exactly two mechanisms for handling a declined request. The first is the `fallbacks` list: each entry must be permitted for the model you requested. The second is a retry that redeems fallback credit by sending a credit token. Outside those two cases the restriction doesn't apply, so a retry that carries no token may target any model.